An existing C# call to `claude-opus-5-5` on the Claude API can be moved to fast mode while keeping the method it already uses. The regular `client.Messages.Create` call carries the setting, so the only edit is in the request parameters: `MessageCreateParams` has a `Speed` property, and the value to give it is `Speed.Fast`.

```csharp
var response = await client.Messages.Create(new MessageCreateParams {
    Model = "claude-opus-5-5",
    MaxTokens = 4096,
    Speed = Speed.Fast,
    Messages = [new UserMessageParam { Content = "Hello" }],
});
```